**Q: Python example for a 300,000-token Claude response?**

Use extended output, a beta available only on the Message Batches API. In the Anthropic Python SDK, call `client.beta.messages.batches.create`, pass the header value through `betas`, and import both request types from the `anthropic.types.beta` modules. This example uses Claude Opus 5.5, which supports the higher cap:

```python
import anthropic
from anthropic.types.beta.message_create_params import MessageCreateParamsNonStreaming
from anthropic.types.beta.messages.batch_create_params import Request

client = anthropic.Anthropic()

message_batch = client.beta.messages.batches.create(
    betas=["output-300k-2026-03-24"],
    requests=[
        Request(
            custom_id="long-form-request",
            params=MessageCreateParamsNonStreaming(
                model="claude-opus-5-5",
                max_tokens=300_000,
                messages=[
                    {
                        "role": "user",
                        "content": "Write a comprehensive technical guide to building distributed systems.",
                    }
                ],
            ),
        ),
    ],
)

print(message_batch)
```

The `output-300k-2026-03-24` value raises the `max_tokens` cap from 128,000 to 300,000. The `custom_id` is the label you later use to find this request's result.